Mei Ling writes a report that counts how many entries in her bookkeeping agent's memory history have been blanked out. Her homemade test marks any entry whose `content` is `null`, and she wonders whether that is the right signal.

For memory stores in the Claude API on Amazon Bedrock (beta), the field to check is `redacted_at`. It belongs to the `BetaManagedAgentsBedrockMemoryVersion` object, which represents one entry in a memory's history, and it is how a caller finds out whether that version was redacted.

Redaction does set `content` to `null`, together with `path`, `content_size_bytes`, and `content_sha256`. Still, Anthropic's sample version object shows `"content": null` alongside `"redacted_at": null`, so an empty `content` is a poor test. Errors are no signal either, since retrieving a redacted version succeeds. Mei Ling switches her count to `redacted_at`.